**When to preload skills into custom subagents**

Custom subagents with preloaded skills, set through the `skills` field of an agent file in Claude Code, work well in three situations. One is isolated task delegation with specific expertise. Another is when different subagents need different skills, as with a frontend reviewer versus a backend reviewer. The third is enforcing standards in delegated work without relying on prompts.